Access to self-hosted Claude Managed Agents is granted on request, and the request is made through your Anthropic account team. Someone who belongs to a Claude Console organization that already has access follows a different path: they sign in to the Claude Console at https://platform.claude.com and switch to that organization.